**Keeping cloud threads small when code is spread out**

Every repository added to a Claude Code project is cloned by every cloud thread, needed or not. When one feature covers server, web, mobile, and desktop code, limit the added repositories to the one or two that almost all tasks use, and let threads fetch the rest on demand. Claude learns where the remaining code lives when you list those repositories in **Project settings > General > Project instructions**. The Projects feature is a public beta for Pro, Max, Ultra, Team, and Enterprise plans.